**Worked Example: Moving a GitHub Repository to Read-Only in a Claude Tag Bundle**

A Claude Tag Bundle can grant Claude write access or read-only access to GitHub repositories, kept as two lists. In this example, an administrator using Anthropic's beta organization API wants Claude to keep reading one repository but stop writing to it.

Her first call is Get Bundle (`GET /v1/organizations/claude_tag/bundles/{bundle_id}`). It returns the Bundle without its grants, because Plugins, repositories, credentials and domains each have their own read endpoint. She therefore calls Get Bundle Repositories:

```
GET /v1/organizations/claude_tag/bundles/{bundle_id}/repositories
```

The response shows the repositories under their current names. Two kinds of access are missing from it by design: access to a personal account's repositories, and access that Claude's GitHub App cannot use now.

Next she calls Update Bundle Repositories:

```
POST /v1/organizations/claude_tag/bundles/{bundle_id}/repositories
```

A move from one list to the other needs both lists, so she sends the write-access list without the repository and the read-only list with it. Each list she sends replaces the stored one. The repository is new to the read-only list, so it must be available to the organization. A list left out of a request is unchanged, and null or an empty list clears it.

The access hidden from her read is left as it is by this update. One case would differ: had she added an `owner/*` entry, the update would have removed access to any repository that Claude's GitHub App no longer reaches in that GitHub organization.